**A Team plan switch and a data deletion reserved for Owners**

On a Claude Team plan, there is a feature whose on/off switch and whose organization-wide data deletion follow the same rule. Admins and Users are excluded from both, so a request to enable it, disable it or delete the organization's data for it has to go to an Owner or the Primary Owner. The feature governed this way is Claude Duet.